Doubling the share of paused turns from 5% to 10% turned a tie into a clear gap in Anthropic's Claude Sonnet 5.5 runs. The lower rate left the two prompt cache lifetimes level within run-to-run variation, and the higher rate made the 5-minute cache cost 54% more than the 1-hour cache. Developers on models besides Sonnet 5.5 and Claude Opus 5.5 can expect a break-even in the same range from prices: cache-write multipliers are shared by all current models, and a cache read never exceeds a tenth of the input price.